**Which connection reads which Git host**

After a merger, Priya administers a company whose code sits on github.com, on a GitHub Enterprise Server, and on a self-managed GitLab instance. Each group wants to share its own Claude plugins with colleagues, and she wonders whether one credential will cover all three.

Organization plugin sync on claude.ai picks its means of access by the repository's host:

* **github.com**: the Claude GitHub App, installed while setting up the sync
* **A GitHub Enterprise Server host**: the organization's GitHub Enterprise App
* **gitlab.com or a self-managed GitLab instance**: the access token stored in the organization's GitLab configuration for that host

Priya therefore needs the Claude GitHub App, the GitHub Enterprise App, and a GitLab configuration for the self-managed host. GitLab configurations are in public beta. In every case, sync reads the default branch, and members' own Git credentials aren't used.